**Message Batches can't bill a linked customer**

Message Batches on the Claude API don't work with customer billing in Claude Platform linked billing (beta), the feature that charges requests to a customer's Claude organization. A request in a batch that bills a customer comes back as an `errored` batch result, with the type `invalid_request_error` and no error code. To get the request processed, send it billed to you.